**Leaving plan mode without rewriting the system prompt**

A coding agent finishes planning and may now edit files. Rewriting the top-level system prompt to say so could invalidate earlier thinking on a Claude model with preserved thinking. The application appends this instead:

```json
{
  "role": "system",
  "content": "Plan mode is off. You can edit files."
}
```

Claude takes it as the operator's word, though following it isn't guaranteed, so the tool-running code remains responsible for limits like read-only mode. This entry in `messages` is a system message, and it requires a model that accepts system messages.